**We have an old system nobody fully understands anymore. Where does Claude come in if we want to modernize it?**

At the very beginning, in the approach laid out in Anthropic's guide "The AI investment firm." The guide's reasoning is that agents work best on systems they can read. Modernization therefore starts with Claude mapping the legacy system and pulling out the business rules buried in its code. The firm chooses what to do with the system after that mapping step: the guide says it can upgrade it in place, port it module by module, or rebuild it on a modern architecture.